**My request declared `code_execution_20260521`, but the response says the caller was `code_execution_20260120`. Did the API ignore my version? My check for the newer string never matches.**

That tag is expected. In programmatic tool calling on the Claude API, where Claude's code calls your tools from a code execution container, response blocks always label the caller `code_execution_20260120`, whichever code execution tool version the request declared. A request using `code_execution_20260521` gets back a `caller` like this:

```json
"caller": {
  "type": "code_execution_20260120",
  "tool_id": "srvtoolu_abc123"
}
```

Change your check so that it compares `caller.type` against `code_execution_20260120` to detect programmatic calls. The tag tells you the call came from code, and it doesn't reflect the version in your request.